**Q: My chat UI streams replies via `text_stream` in the Anthropic Python SDK, with `BetaAutoResumeMiddleware` on and the `fallbacks` param set. Occasionally users see the opening paragraphs twice. What's going on?**

With auto-resume on, a fallback model starts the text again instead of continuing it. Text that came before a `fallback` block can therefore be repeated after it.

Your UI can't notice this through `text_stream`, because that iterator doesn't include the `fallback` block. The fix has three parts:

1. Read the stream's events instead of `text_stream`.
2. When the `fallback` block arrives, clear the text you have displayed for this reply since the last tool result.
3. Send the history back unchanged.

Only the display gets cleared. Don't trim the repeated text out of the messages you return to the Claude API.